A release manager, Dario, wants a short notebook cell that asks one question about his repository and prints the answer. He has already written `git_mcp`, the dictionary that defines the Git MCP (Model Context Protocol) server, but he lacks the code that sends the question and collects the reply.

The Claude Agent SDK for Python handles this with `ClaudeSDKClient`, configured by `ClaudeAgentOptions`. The Claude Cookbook pattern opens the client, sends a query and loops over the response messages:

```python
from claude_agent_sdk import ClaudeAgentOptions, ClaudeSDKClient

messages = []
async with ClaudeSDKClient(
    options=ClaudeAgentOptions(
        model="claude-opus-5-5",
        mcp_servers=git_mcp,
        allowed_tools=["mcp__git"],
        disallowed_tools=["Bash", "Agent", "WebSearch", "WebFetch"],
        permission_mode="acceptEdits",
        setting_sources=[],
    )
) as agent:
    await agent.query(
        "Explore this repo's git history and provide a brief summary of recent activity."
    )
    async for msg in agent.receive_response():
        messages.append(msg)

print(messages[-1].result)
```

The final answer sits in the `.result` attribute of the last message, which is why Dario keeps the messages in a list.